# Choosing a filter for Managed Agents deployment runs

The Claude API's `GET /v1/deployment_runs` endpoint (Managed Agents, beta) lists the runs that deployments have produced. All of its filters are optional query parameters. Pick them by the question you need answered.

**Which deployment matters?** For a single one, pass `deployment_id`. For a workspace-wide view, leave the parameter out, and runs from all deployments in the workspace are listed. The filter won't warn you about an unknown ID: the response is a 200 with no runs in `data`.

**Did session creation work?** The boolean `has_error` splits runs by outcome. Use `true` for runs carrying an `error` and `false` for runs carrying a `session_id`. With no value sent, you get all runs.

**What started the run?** Set `trigger_type` to `"schedule"` for runs fired by the deployment's cron schedule. Set it to `"manual"` for runs started by creating a session directly against the deployment. Omitting it keeps both kinds.

**When was the run created?** Four date-time parameters bound the creation time, and they differ in whether the boundary instant counts:

| You want runs created | Parameter | Boundary |
|---|---|---|
| strictly after a time | `created_at[gt]` | excluded |
| at or after a time | `created_at[gte]` | included |
| strictly before a time | `created_at[lt]` | excluded |
| at or before a time | `created_at[lte]` | included |

As an example, someone asking whether the schedule has produced failures since the start of November 2026 would send `trigger_type=schedule`, `has_error=true` and `created_at[gte]=2026-11-01T00:00:00Z`.